Legacy ZDR, combined with self-hosting, defines the sole exception to the zero data retention (ZDR) status of Claude Managed Agents (beta). Outside self-hosted Managed Agents under Legacy ZDR, the product is not eligible for ZDR. The exception belongs to ZDR alone. HIPAA has no listed counterpart, and its status is not eligible for all Managed Agents sub-features.